Before committing her team to a pattern for in-chat dashboards, an engineering lead draws up a checklist: data must outlive a session, open windows must stay current, and teammates must be able to add their own views. She wants a design to compare it against.

The email-agent demo in anthropics/claude-agent-sdk-demos has one, the UI State and Components Specification, which lists six design goals:

1. Separation of concerns: actions and listeners manipulate data, and components handle presentation.
2. Persistence: UI state, the stored application data, survives across sessions.
3. Reusability: several components can render the same state differently.
4. Real-time updates: changes reach all connected clients immediately.
5. Type safety: full TypeScript support, with generics and schemas.
6. Extensibility: users can easily create custom state types and components.

Her three requirements match goals 2, 4 and 6.